From 1 minute up to 1 hour within the day, and daily, weekly or monthly across days: these are the intraday and interday intervals at which the LSEG Financial Analytics Plugin can obtain historical pricing summaries. Any instrument identified by a RIC is covered. LSEG's LFA MCP Server provides the data through its `~~time-series` tool, `tscc_historical_pricing_summaries`.